**Q: Can I pin a Claude Code plugin marketplace to an exact commit? Some of my team haven't updated in a while, in case that's relevant.**

Yes, and your team's versions are very relevant. Claude Code 2.1.325 (November 13, 2026) changed the marketplace `ref` to accept the full ID of any commit that is on a branch or tag. The catch is that clients older than 2.1.325 can't clone a pin like that. A marketplace pinned to a commit ID stops loading for anyone on an earlier version. Have teammates run `claude --version` to see what they have installed, and get them to 2.1.325 or later before you switch `ref` to a full commit ID.